`perf_fields` and `metrics_md` are two optional top-level fields of the hillclimb `state.json`, the adapter-to-renderer file in Claude Platform's eval report tooling. `perf_fields` is an array that names the runtime fields to surface in the report, and a default set applies when it is absent. `metrics_md` is a string containing a free-text rubric written in markdown.

```ts
{
  perf_fields?: PerfField[],
  metrics_md?: string,
}
```